A chat bot at an advertising agency posts a message whenever a plugin upload is blocked. It prints "Problem found in your content:" followed by the scan's `reason`, and authors have started hunting for problems that were never found.

The bot skips a field. In the Plugins API on Claude Platform, the meaning of `reason` in the `content_scan` object depends on `status`. When `status` is `errored`, the object has no `assessment`, and `reason` explains why the scan ended in an error. It does not name a concern about the files. For a scan that is `completed` with `fail`, `reason` does give the main concern.

The repair is to read `status` before acting on `reason`. For `errored`, the bot should report that the scan itself went wrong and should not look for an `assessment`.